Teams that form flexibly around real problems, projects with a wider scope, and learning from in-house experts at scale are the changes Anthropic says it observes among its own staff. The company links all three to employees becoming fluent with AI. Writing about Claude Academy on August 20, 2026, Anthropic described AI fluency as the foundation it needs in order to have impact.